Tomás ships a message broker that many customers already run. He worries that tightening validation of settings will stop existing installations from starting after an upgrade.

In the Claude Security plugin for Claude Code, the Configuration Interaction Audit (stage 3 of the attack-surface-analysis skill) addresses this directly. Its fixes must not change behavior for any valid configuration. Some fixes, however, reject a configuration that the program previously accepted, and the audit calls such a fix a compatibility break. Claude is told to write that fix all the same and to mark it in the report as a break for the user to weigh. Tomás gets the proposed change together with the label, and the decision about accepting the break for his customers stays with him.